`top_p`, the nucleus sampling parameter in Claude's Messages API, defaulted to 0.999 up to May 22, 2025. On that date Anthropic changed the default to 0.99, and the change covered all models. The stated aims were to increase answer quality and decrease tool errors. Developers could revert the change by setting `top_p` to 0.999 in their requests.